**Retrospective: a latency climb that had to be restarted**

Our goal was a faster response from a Claude-powered code-search helper with no loss in answer quality. Hill-climbing against a fixed eval, the loop behind `/claude-api hillclimb`, suits that goal: lowering latency or cost with quality held steady is as common a target as raising the quality score. The loop was easy to run. Our first attempt failed on each of the four disciplines that decide whether it works.

1. **Reading transcripts.** We looked at summary stats and guessed at causes. The actual transcripts showed different failures from the ones we had imagined.
2. **Attribution.** We shipped several edits together and could not tell which change produced which effect.
3. **Record keeping.** Nobody kept a clean list of what had been tried, and one idea was tested twice.
4. **Separation of cases.** We tuned on the cases we scored on, which inflated our confidence.

The fourth lapse invalidated our headline. We had reported gains on cases we had been reading all along, and those gains are only the process. The result is the delta on the test set compared with the starting point.

On the second attempt we followed all four disciplines. We also discussed stopping in advance. The loop ends naturally when the score stops moving or when the budget runs out, yet the number of rounds and the moment to stop are the user's call. We stopped once the number had flattened, with budget still remaining.